Someone who wants to change QuickBooks Online records without leaving Claude can use a plugin from the Claude marketplace built for that job. The plugin's own description says it gives Claude both read and write capability, in these words: "This connector lets Claude securely read from and write to QuickBooks Online." The plugin is called Meridian Connector for QuickBooks.